An engineer routes a helpdesk's ticket-tagging job to Claude Haiku 5.5, reusing a TypeScript helper written for an older model. The helper grants a small, fixed allowance of reasoning tokens on each call, and now every call comes back as a 400.

The allowance is the `budget_tokens` parameter, and Claude Haiku 5.5 rejects it with a 400. In the Claude API, this model supports adaptive thinking only, the mode that takes no token budget, and it is on by default. The repair is to delete this older-model line from requests bound for Claude Haiku 5.5:

```typescript
thinking: { type: "enabled", budget_tokens: 1024 },
```

No replacement line is required, because adaptive thinking already runs on Claude Haiku 5.5 when the request leaves `thinking` out.